Three days ago a legal operations manager at a telecom company stopped her regulatory monitor setup midway. She is back now and can't remember how far she got, and she fears being walked through every question again.

When she re-runs `/regulatory-legal:cold-start-interview`, the skill in Anthropic's regulatory-legal plugin checks the configuration file. If it finds a paused configuration, marked by a `<!-- SETUP PAUSED AT: -->` comment, Claude greets her with the place she stopped and a choice: "Welcome back. You paused at [section]. Your earlier answers are saved. Pick up where we left off, or start over?" She can resume or begin fresh. The skill tells Claude not to re-ask questions she already answered, so resuming takes her straight to what remains open.